An endpoint administrator at a design agency plans a one-line policy that limits what staff can download from remote servers. Since it has a single setting, he expects no other effect and means to send it to every laptop at once.

The setting is Claude Desktop's `remoteFileDownloads` key, which covers SSH hosts and Code sessions in WSL. Device management suits his goal, because users can't edit a machine-scoped profile or policy. His expectation is wrong, though: a profile or policy, even one that holds only `remoteFileDownloads`, also changes how WSL sessions and shell commands in Code sessions work on the device.

He updates all devices to Claude Desktop 5.1231.0 or later, which the key requires. Then he tries the policy on a laptop whose owner uses WSL and shell commands daily before sending it wider.